# Tenant administrators in Claude for Government

Claude for Government keeps tenant-level authority on its own membership list. The people on that list are tenant administrators, and they are managed on the Admins page of the tenant admin portal.

The list is independent of the roles that people hold inside organizations. Putting a person on it does not make them the owner of any organization. The reverse also holds: promoting someone to organization owner leaves the tenant administrator list unchanged.

Membership opens every page of the tenant admin portal. A tenant administrator can:

- create organizations
- configure sign-in and provisioning
- write routing rules
- distribute seats
- set spend caps
- set tenant-wide configuration

The reach extends into individual organizations as well. A tenant administrator may open the admin view of any organization in the tenant and act on that organization's behalf.

Administering the tenant and using Claude are separate matters. Neither organization membership nor a seat is required to be a tenant administrator. Someone who administers the tenant without belonging to any organization appears as **No organization** on the Admins page, and that person cannot use Claude until they join an organization.

An agency's existing tenant administrators add new names to the list themselves. The process is self-service, and Anthropic does not need to take any action. A grant applies immediately, and the new administrator finds the tenant admin view available the next time they load the portal.